A two-person team making a newsletter-drafting tool has registered its app so publishers can pay for their own Claude usage. A friendly publisher agrees to try it before launch, but the publisher's finance lead is unable to link the app.

Check whether she is a test user. With Linked billing, a beta feature of Claude Platform OAuth, only an OAuth app's test users can link it until the app is live. The team must first add the test customer's approver, someone with the Admin or Billing role in that customer's Claude organization, as a test user. The build goes in this order:

1. Set up the OAuth app.
2. Link and bill a test customer, after adding its approver as a test user.
3. Test and publish the app.